**I run infrastructure for a living. How much autoscaling and container cleanup should I plan to build around Claude Managed Agents?**

None for containers that run in Anthropic's infrastructure. In Claude Managed Agents (beta), you define an environment, which is a reusable configuration template, and containers are spun up from it. Anthropic then handles three jobs: scaling, the container lifecycle and work orchestration. Your part is the template's configuration, such as its network policy and packages, plus passing its `environment_id` when you create a session.

The picture differs for a self-hosted environment (`config: {type: "self_hosted"}`). There the agent loop stays on Anthropic's side, but `bash`, file operations and code execute in a container that you control, through an outbound-polling worker.